Holding Legacy Zero Data Retention (ZDR) together with a Business Associate Agreement (BAA) with Anthropic changes how a company proceeds on Claude Platform. Such a company must not declare its existing organization free of protected health information (PHI), whether through its account team or in the Verification Portal. A new organization is instead the place to use Enterprise Frontier Safeguards (EFS), the feature that a company can offer in beta to the customers it serves Claude to.